**Q: In the Chat SDK × Claude Managed Agents quickstart, what's the box that shows up at the end of a research answer, and where does it come from?**

That box is a Chat SDK card, a structured message from Vercel's Chat SDK. In the quickstart (`managed-agents/chat-sdk` in anthropics/claude-quickstarts), `runTurn` closes every research turn with one, and a research turn means any turn that called `web_search`. The card is built in `src/card.tsx` as JSX, using `@jsxImportSource chat`. It has two parts: JSX containing a `LinkButton` that points to the Managed Agents session's trace in the Anthropic Console, and a `fallbackText`, which is sent on surfaces that cannot render the JSX, such as the web adapter.